**Seven platforms, one release stage for SDK refusal retries**

Teams on Microsoft Foundry, on either Google Cloud offering (Claude Models on Google Cloud, Google managed or Anthropic managed), on Claude Platform on AWS, on Amazon Bedrock or Amazon Bedrock (bedrock-runtime), or on the Claude API can all have an SDK retry refusals with a fallback model. Each of the seven offers the capability in beta. The feature is called client-side refusal fallback.